Nobody at a crop-advisory startup wants to rewrite prompts before harvest. The app still runs on 4.x Claude models through Claude Models on Google Cloud (Anthropic managed), and a farming cooperative has asked to hold its safety data in its own bucket. The team fears a forced migration.

Enterprise Frontier Safeguards (EFS) lets eligible customers use supported models with safety data in a bucket that the vendor or the customer holds. Six 4.x models are supported for customer traffic on this platform and on the Claude API, in beta on the Messages API: Claude Opus 4.8, Claude Opus 4.7, Claude Opus 4.6, Claude Opus 4.5, Claude Sonnet 4.6 and Claude Haiku 4.5.

If the app uses only these, the model choice can stay. The startup still needs Anthropic's approval to offer EFS, and a cooperative that holds its own bucket and key must be eligible.